The "Slack and Teams message sweep" is a Claude Academy use case for Claude Cowork that takes roughly 10 minutes. In it, Claude goes through a user's unread Slack direct messages and mentions, the Microsoft Teams activity feed and the Gmail inbox. It returns the results grouped by topic and writes reply drafts for the items that need a response from the user.